# Scenario: a repository review that loses one subagent

A developer runs Anthropic's Python orchestration mode example, asking `claude-opus-5-6` to hunt for flaky tests. Suppose the model calls the `Workflow` tool with five subtasks, and the API call of the third subagent raises an exception after a dropped connection.

The run keeps going, because every agent passes through this wrapper:

```python
def run_one(prompt: str) -> str:
    try:
        return journaled(prompt, lambda: run_subagent(model, prompt))
    # One failed subagent must not end the run
    except Exception as error:
        return f"(subagent failed: {type(error).__name__}: {error})"
```

The third slot now holds the failure string. The other four results are stored in the journal, a local JSON file keyed by the SHA-256 of each prompt.

Verification follows, using the same `run_one`, so verifiers get identical journaling and identical failure isolation. Each is handed a subtask together with its result and told to attack it: rebuild the claims with bash, and answer refuted if unsure. Those commands execute on the developer's machine without a sandbox. A verifier reports through the `report_findings` tool with a summary of `confirmed: <why>` or `refuted: <why>`, naming the file:line or command output that settled the question.

The orchestrator then receives all five entries in a single string. Nothing is removed, including refuted entries and the failed one: `[agent 3: ...]` shows the failure text, and `[verify 3]` comes directly beneath it. Judging each finding against its verdict is left to the orchestrating model.

If the developer reruns the job and the same prompts are dispatched, the four completed subtasks come from the journal and the third is computed again. The journal deduplicates across runs, not inside one wave, and deleting the file forces a fresh start.